**What stays constant when a computer use application changes platform**

A software vendor that ships a desktop agent to customers on different clouds needs to know which parts of the product vary. With the computer use tool, which gives Claude screenshots plus mouse and keyboard control, the model list varies and the execution environment remains the vendor's own.

Computer use runs on the client side. The application captures and stores screenshots and files in its own environment, and Anthropic does not store them, though it processes screenshots and action requests in real time during the API call. The tool is eligible for HIPAA readiness and for zero data retention on `/v1/messages` calls that include the `computer` toolset or tool. Restrictions on zero data retention apply to Covered Models.

For a worked starting point, the vendor can study `computer-use-demo` in the `anthropics/claude-quickstarts` GitHub repository, a complete Docker-based reference implementation.

Model choice needs more care. Claude Opus 5.5, Opus 5, Opus 4.8, Sonnet 5.5, Sonnet 5 and Haiku 5.5 form the common core, available without beta status on the Claude API, Google Cloud (Anthropic managed and Google managed), Microsoft Foundry (hosted on Anthropic and hosted on Azure), Amazon Bedrock, Amazon Bedrock (bedrock-runtime) and Claude Platform on AWS.

Individual platforms extend that core. A customer on Claude Platform on AWS gets the six core models plus Claude Fable 5.2, Fable 5.1, Fable 5, Opus 5.6 and Sonnet 5.6. That platform lists no Claude Mythos model for computer use, so a Mythos-based configuration of the agent has no listed support there.